# How to confirm that an EFS workspace writes to your Cloud Storage bucket

These steps apply to Enterprise Frontier Safeguards (EFS), which is in beta, on Claude Models on Google Cloud (Anthropic managed). They assume that you already created a workspace, selected the **Enterprise Frontier Safeguards** card, chose your Google Cloud Storage bucket under both storage settings, and saved.

1. **Address the new workspace.** Put the ID of the new EFS workspace in each test request. The same ID belongs in every later request that you want EFS to cover.

2. **Keep the requests harmless.** Write test prompts that hold no sensitive data. Until the bucket selection takes effect, such requests are the only ones that the workspace should get.

3. **Look in the right folder.** Open your organization's folder in the bucket and watch `safeguards-data/slab/` for new objects.

4. **Read the result narrowly.** The objects that arrive are Sealed Safety Data, which EFS stores under the **Sealed Safety Data storage** setting. Transcripts and Safety Cases fall under a second setting, **Safety Case and Transcript storage**, and the arriving objects tell you nothing about whether those two reach the bucket.

5. **Check the second setting in the Claude Console.** Go to the Workspaces page at https://platform.claude.com/settings/workspaces and select the workspace. Under **Data retention**, the **Cases, transcripts** entry should name your bucket.

After the first new object appears in step 3, continue with test requests alone for 10 more minutes before you move real traffic.